**The `available` resumption type in Resumable Messages**

`available` is the `type` that `stop_details.resumption` carries when a paused Claude turn can be continued with a token. Resumable Messages (beta header `resumption-2026-10-08`) let one assistant turn span several requests, and the client sends another request only while that type is present. Once it is absent, the client quits resuming and reads `stop_reason` to choose its next action. Responses that stop with `end_turn` or `tool_use` omit the `resumption` field entirely. This Python SDK check reads the field only for the three stop types that can pause, where `paused` is the final message of a stream:

```python
resumption = None
if details := paused.stop_details:
    match details.type:
        case "max_tokens" | "server_timeout" | "pause_turn":
            resumption = details.resumption

keep_going = bool(resumption and resumption.type == "available")
```